High effort can be requested in two spellings when configuring an agent in Claude Managed Agents (beta): the string `"high"` or the object `{"type": "high"}`. Either one is a valid value for `effort`, a key that goes inside the object form of the agent's `model` field. The remaining level strings are `low`, `medium`, `xhigh` and `max`. Both lines below ask for high effort on `claude-opus-5-6`:

```json
{"id": "claude-opus-5-6", "effort": "high"}
{"id": "claude-opus-5-6", "effort": {"type": "high"}}
```